**Explicit cache breakpoints in a multi-turn conversation**

An explicit breakpoint is a `cache_control` field placed on an individual content block. To cache a Claude Messages API conversation incrementally, put one on the system prompt's text block and, each turn, one on the final block of the final user message. That message's `content` is passed as a list of blocks. With the Python SDK:

```python
client = anthropic.Anthropic()

response = client.messages.create(
    model="claude-opus-5-6",
    max_tokens=1024,
    system=[
        {
            "type": "text",
            "text": "...long system prompt",
            "cache_control": {"type": "ephemeral"},
        }
    ],
    messages=[
        {"role": "user", "content": "Tell me about the solar system."},
        {"role": "assistant", "content": "It consists of eight planets and other objects."},
        {
            "role": "user",
            "content": [
                {"type": "text", "text": "Good to know."},
                {
                    "type": "text",
                    "text": "Tell me more about Mars.",
                    "cache_control": {"type": "ephemeral"},
                },
            ],
        },
    ],
)
```